**Moving from Messages API calls to agents: what comes along**

A developer turning a Messages API application into an agent shouldn't assume that every feature in use will transfer, because only some do. The place to confirm a given feature is the Availability section on that feature's page. Two examples that do work with Claude Managed Agents on Claude Models on Google Cloud (Anthropic managed) are the Files API and the MCP connector. The connector is in beta on this offering, and so are its client-side MCP helpers.